Evidence that prompt caching works comes back with the Claude API response itself. A Ruby developer can send a request carrying a `cache_control` marker more than once and print the cache figures each time. In the Anthropic Ruby SDK, those figures sit on the response's usage object as `cache_creation_input_tokens` and `cache_read_input_tokens`.

```ruby
2.times do
  message = client.messages.create(
    model: :"claude-opus-5-6",
    max_tokens: 16000,
    system_: [{ type: "text", text: reference_text, cache_control: { type: "ephemeral" } }],
    messages: [{ role: "user", content: "Give a one-line summary" }]
  )
  puts "created: #{message.usage.cache_creation_input_tokens}"
  puts "read: #{message.usage.cache_read_input_tokens}"
end
```